The triage instruction given to Claude Tag in an escalations channel should state that only a P1 mentions a person. It should also supply three details about the team: its severity levels, its owners and its P1 contact. Those three can be left out when the channel's history already shows them. The instruction is sent once in the channel, and Claude then assigns a severity and an owner to each new escalation.